# Configuration review: a Claude Desktop 3P rollout targeting v1.32885.1

An administrator submitted this change list for a third-party (3P) deployment of Claude Desktop. It is a summary of intent, not file syntax.

```text
1. bootstrapUrl: https://svc:secret@config.example.com
2. claudeAiImport.exportEnabled: true (claudeAiImport.enabled not turned on)
3. allowedPluginMarketplaces: url source, automatically installed plugins, no manifestSha256
4. otlpHeaders: static collector token
5. coworkEgressAllowedHosts: packages.example.com:8443
```

**Line 1, blocking.** Since the breaking change in v1.32352.0 (2026-08-17), managed-config URL settings reject embedded credentials, and this configuration would fail to load until `svc:secret@` is removed. Send authentication with `bootstrapHeaders` or `bootstrapHeadersHelper`, available from 1.32885.1.

**Line 2, blocking.** `claudeAiImport.exportEnabled` was added in v1.32352.0 and is off by default, but turning it on alone is not enough. Users can export the computer's chats, Cowork tasks and Code sessions from Settings > Import & export, as a zip another install can import, only when `claudeAiImport.enabled` is also `true`.

**Line 3, blocking.** The `url` source (beta, v1.32352.0) serves a hosted `marketplace.json` and delivers plugins as zip archives over HTTPS without git on the device. `manifestSha256` pins the exact manifest, and automatically installed plugins require it.

**Line 4, suggestion.** Version 1.30096.1 (2026-08-13) added two alternatives to static `otlpHeaders` for telemetry exports: `otlpAuthMode` set to `inference-credential`, which reuses the signed-in user's inference token, or `otlpHeadersHelper`, an executable that prints the collector headers as JSON.

**Line 5, approved.** From v1.32352.0, a `:port` suffix also applied to shell commands and package installs in Cowork sessions. On earlier versions those could not reach a port-scoped host at all.